Edited history is a risk for thinking blocks in the Claude API. A thinking block comes from Claude's reasoning and is sent back on later turns so that Claude keeps that reasoning. Three kinds of change can make later thinking blocks invalid: a change to the system prompt, to the tools, or to earlier messages. The rules for preserved thinking say which edits are safe.